**Subagents that sleep on a usage limit in unattended retry mode**

*Q: I run Claude Code in unattended retry mode overnight. When a subagent hits a usage limit, it just sleeps until the limit resets. Any way to cut that short?*

For some limits, yes. On December 3, 2026, Claude Code 2.1.336 added this variable:

```
CLAUDE_CODE_RETRY_WATCHDOG_MAX_SUBAGENT_MODEL_LIMIT_WAIT_MS
```

It lets unattended retry mode end a subagent's wait at a usage limit instead of leaving the subagent asleep until that limit resets. Note the scope: it was added for some usage limits, not for all of them, so don't expect it to end every wait. It also concerns a subagent's wait specifically, in unattended retry mode.